Not knowing which series of steps a Claude application will execute makes instrumentation, testing, and evaluation harder. Developers often find themselves in that position when Claude has been handed basic tools and left to plan the route itself. This difficulty is a downside of agents, and it contrasts with workflows, whose calls to Claude are all defined ahead of time.